Lena manages tooling for a game studio. Her artists mock up menus with Claude every day, mostly by asking in chat, yet the design usage numbers she reviews look close to flat.

The numbers are narrower than she assumed. On Claude Team and Enterprise plans, the Claude Design usage analytics cover claude.ai/design only, which is the standalone Claude Design app. They don't include designs made in conversations or in the Artifacts tab, so the chat-made mockups never appear there. Artifacts made in those two places are recorded at the artifact level in the Compliance API.

A second limit matters if she wants an event history for the standalone app: standalone Claude Design doesn't support audit logs.